A team building an inventory system has an agent working in its API codebase. Halfway through, they realize that the agent also needs the shared utilities project, and a developer looks for a way to add it to the run in progress.

Claude Managed Agents (beta) attaches GitHub repositories for the whole lifetime of a session. A `github_repository` resource, the entry that clones a repo into the container, is set up during initialization, and changing which repositories are mounted requires creating a new session.

The fix in TypeScript is a fresh `sessions.create()` call listing both:

```ts
const session = await client.beta.sessions.create({
  agent: agent.id,
  environment_id: envId,
  resources: [
    { type: 'github_repository', url: 'https://github.com/owner/api',
      authorization_token: process.env.GITHUB_TOKEN },
    { type: 'github_repository', url: 'https://github.com/owner/utils',
      authorization_token: process.env.GITHUB_TOKEN },
  ],
});
```

A repository's `authorization_token`, by contrast, can be rotated while the session runs.